**Deciding whether the React Native Meeting Embed flow fits a mobile project**

The GitHub repository anthropics/knowledge-work-plugins holds a partner-built Zoom plugin for Claude, which helps with planning, building and debugging Zoom integrations. One of its use-case guides, "React Native Meeting Embed", covers placing Zoom meetings inside a mobile app built with React Native. The guide describes when it applies, and that description can be turned into three questions about a project.

*Is the app already written in React Native?* The guide starts from an iOS/Android app that already uses React Native.

*Do meetings need to happen inside the app?* The flow is for apps where joining or starting a Zoom meeting has to be part of the app's own navigation.

*Whose meeting interface will users see?* The flow suits a team that wants the Zoom Meeting SDK UI, reached through the React Native wrapper, and that does not want a custom video stack.

A project that answers yes to the first two questions and wants the Meeting SDK UI matches the case that the guide was written for. The guide then names a skill chain, meaning an ordered list of the plugin's skills to work through:

1. `meeting-sdk/react-native`, which covers the wrapper APIs and platform setup.
2. `zoom-oauth`, which covers token handling on the backend. Two tokens are involved, the SDK JWT and the ZAK.

The chain therefore deals with the wrapper and the mobile platforms first, and the backend tokens come second.